**Does Claude Cowork automatically reach our Drive and e-signature tool when triaging NDAs? And is DocuSign required?**

Access is set up tool by tool. You add a connector, the link that lets Claude work directly with one of your systems, for each tool you want Claude to use. For NDA triage in Claude Cowork, the suggested connectors are Google Drive, Microsoft 365 and DocuSign. DocuSign is marked optional, so you can triage NDAs without it; it comes into play if you want cleared NDAs routed to DocuSign for signature. Permissions and access stay in your hands, so you control what Claude can reach in those systems.